**Q: `desktop_extension_blocklisted` in the Compliance API: that's just our org's own deny list, right? And which event reverses it?**

No, it refers to the global blocklist. In the Compliance API activity feed (`GET /v1/compliance/activities`), `desktop_extension_blocklisted` means a desktop extension was added to the global blocklist. The reverse event is `desktop_extension_unblocked`, which is recorded when an extension is removed from the global blocklist.

Both activities carry the DXT extension ID in the `extension_id` string, so a block and a later unblock of the same extension share that value. Changes to an organization's own allowlist have separate types: `desktop_extension_allowlisted` for an addition and `desktop_extension_removed_from_allowlist` for a removal.